`.jj` and `.sl` are the metadata directories of the Jujutsu and Sapling version control systems, respectively. Claude Code 2.1.86, released on March 27, 2026, added both names to its version control system (VCS) directory exclusion lists. As a result of that change, the Grep tool and file autocomplete in Claude Code stopped descending into those directories.